How can a prompt-approval server tell a real request from a stranger posting to its public URL? A developer at a wedding-planning marketplace is about to invent her own token scheme to answer that question.

Inference hooks, the Claude Enterprise feature that sends prompts and tool calls to an organization's AI security server for an allow or deny verdict, already sign their requests. When the endpoint is saved for the first time in claude.ai, a webhook signing secret is generated and revealed once. Her server uses that secret to verify the signature on every request it receives, and the connection test is one of those requests. She has to copy the secret and store it securely before clicking **Next**. It cannot be retrieved later. If she loses it, the only remedy is to rotate it.